Claude Code, used with an API key, is a covered surface for Access Transparency, the Claude Platform feature that records human views of customer content by Anthropic personnel. Its API traffic is covered as Claude API traffic, so a human view of that content generates an `anthropic_access` event on the Compliance API Activity Feed. The coverage is stated for Claude Code using an API key.